When independent Model Context Protocol (MCP) servers and clients discover and load agent skills in a consistent way, the Skills Over MCP Working Group's interoperability criterion is satisfied. When SDKs and hosts pass the conformance scenarios that apply to them, its implementation criterion is satisfied. These two stand beside the group's specification criterion, which Final SEP-2640, the Skills Extension proposal, achieved.